A plant manager at a small machine shop has no live system connections, only nightly spreadsheet exports, and wonders whether any AI tooling could help with quoting and breakdowns. Claude for Manufacturing, a plugin in the anthropics/claude-plugins-official GitHub repository, is designed for that case. Its skills cover plant work such as quoting make-to-order jobs, writing nonconformances and 8Ds, diagnosing breakdowns and reporting the morning numbers. According to its README, eleven of the twelve skills work with no connectors: scheduled exports are "the designed path, not a fallback," and a folder of CSVs runs them. She installs it from the Claude plugin directory and says "set us up."

She should weigh its status first. The README calls it a reference implementation that is not actively maintained or monitored and does not accept contributions. It is provided AS IS, without warranty, and issues may not receive a response.